To record which agent is doing what in a Claude Code project, a plugin can split one file into two parts. Structured values go in YAML frontmatter: `agent_name`, `task_number`, `pr_number`, `coordinator_session`, `enabled` and `dependencies`. The prose below the frontmatter states the assigned task and the criteria for success, such as "Tests passing" and "PR created and CI green". A file named `.claude/multi-agent-swarm.local.md` illustrates the layout. The plugin-settings skill in the plugin-dev plugin (anthropics/claude-plugins-official) calls this arrangement "Agent State Management".

```markdown
---
agent_name: auth-agent
task_number: 3.5
pr_number: 1234
coordinator_session: team-leader
enabled: true
dependencies: ["Task 3.4"]
---
```